**Restricted profiles with no event to announce them**

You registered an endpoint for restrictions and bans on your user profiles, and it stays quiet. That is expected: organization webhooks (Claude API, beta) accept `user_profile.enforcement_action_opened` and `user_profile.enforcement_action_resolved` on an endpoint, though delivery of these two isn't live. To see where your profiles stand, list them by enforcement status, which is the catch-up step for this event group. Absence from all of those lists means that a profile has no open enforcement action.